A product analyst at a software company wants a chart of which Claude model her colleagues picked for their claude.ai conversations. She had planned to send round a survey and trust people's memories.

The Compliance API's List chats endpoint, `GET /v1/compliance/apps/chats`, already reports this per chat. Each object in the `data` array has a `model` field holding the model selected for that chat, for example `claude-opus-5`. She can page through the list and count chats by that value.

One exception affects the totals. The field is a string or null, and it may be null for legacy chats that never had a model recorded. Her aggregation should give those rows their own bucket, such as "not recorded", so that a null neither breaks the count nor gets assigned to a model by guesswork.